On receiving `span.outcome_evaluation_start`, a Claude Managed Agents (beta) client learns that scoring has begun for one iteration of an outcome, the rubric-graded task set by `user.define_outcome`. Scoring is done by the grader, which runs in its own independent context window. Two payload fields identify the pass: `outcome_id` names the outcome, and `iteration` gives its position. Counting is 0-indexed, so the first graded iteration is `0` and the second is `1`.